**Promotion of a prompt version in Claude Managed Agents**

Promotion in Claude Managed Agents means updating the config value that tells production callers which agent version to pass when they create sessions. Production code is left unchanged. Reviewers therefore approve a version number in config instead of a code diff, and the new value is picked up across all runners. Not needing a deploy comes with a tradeoff: prompts can be changed through the API with no built-in approval. It is the same tradeoff a team accepts with feature flags or any other config managed through an API instead of through code.